**Choosing a Patsnap IP Plugin Skill for Strategy and Idea Work**

The Patsnap IP Plugin for Claude comes with one connector, Patsnap IP, which connects to connect.patsnap.com, and seven skills. Three of the skills address strategy and early ideas, and this guide helps choose among them.

**Is the subject one particular company's technology?** Use competitive-patent-analysis. It is meant for analyzing a single company's strongest technology directions and its representative patents. Its steps include confirming the company and its subsidiaries, and verifying patent families where the data permits.

**Is the goal to plan patent protection?** Use ip-portfolio-analysis, which applies to either a project or a whole company. It takes the user's own patent coverage together with competitor activity, across set dates and countries, and recommends things such as technical directions and patent groups.

**Is the material raw research and development (R&D) work?** Use ip-innovation-harvesting. It accepts real R&D problems, proposals or invention disclosures and works to turn them into patentable ideas. The supplied facts are kept, then compared with prior art, and the skill lists the differences along with the experiments that are still needed.

**Does none of these fit?** The plugin's four remaining skills cover other tasks:

- ip-novelty-search is for checking whether an invention or technical proposal is new.
- ip-fto-search handles freedom-to-operate research.
- ip-eou-investigation looks for third-party products that may use the user's patents.
- patent-search-report-reviewer quality-checks search reports that already exist.